**New instructions for an agent without paying to reprocess the conversation**

An agent running a long session may need different instructions before the session ends, and the cost to avoid is paying to process the whole conversation again. Anthropic says an agent on Claude Opus 4.8 can get those instructions without that reprocessing cost, because the prompt cache hits are kept when the change is sent as a system message after a user turn. This claim appears in the Anthropic changelog entry on mid-conversation system messages, titled "Change instructions mid-conversation and keep your cache."